**At which moment do a Skill's instructions actually reach Claude: session start, or later?**

Later. An Agent Skill loads in stages, shown here with a custom Skill named `pdf-processing`:

1. From startup, the system prompt holds the Skill's name and description.
2. The user asks for something, such as extracting a PDF's text and summarizing it.
3. Claude reads the instruction file through bash, which brings it into context:

```bash
cat pdf-processing/SKILL.md
```

4. Claude decides whether any referenced files are needed. This request involves no form filling, so `FORMS.md` stays unread.
5. Claude completes the task with the instructions from `SKILL.md`.

The instructions arrive at step 3, only after a request matches the description.